A firmware team's Slack helper is written in Python and already calls Claude. The team wants refused questions passed to another model automatically, and wants replies delivered progressively. What does the call look like?

Server-side fallback, in beta on the Claude API and Claude Models on Google Cloud (Anthropic managed), retries a refused request on another model in the same call. With the Python SDK it takes `client.beta.messages.create` plus two arguments, `fallbacks` and `betas`, next to the usual `model`, `max_tokens` and `messages`:

```python
client = anthropic.Anthropic()

stream = client.beta.messages.create(
    model="claude-opus-5-6",
    max_tokens=1024,
    fallbacks="default",
    messages=[{"role": "user", "content": "Explain watchdog timers."}],
    betas=["server-side-fallback-2026-07-01"],
    stream=True,
)
```

Because of `stream=True`, the call returns events that the helper iterates over with `for event in stream`.